**I printed the actions on a Claude Enterprise custom role and one just says `use`. Use what?**

The action is only half of the permission. In the Admin API, each `rbac_role_permission` object pairs a `resource`, the thing it applies to, with an `action`, what it grants on that thing. A resource is one of five kinds: the organization's product features, a connector tool, a connector OAuth scope, one connector, or every connector.

Read the `resource` next to your `use` row. It might look like this:

```json
{
  "type": "rbac_role_permission",
  "resource": {
    "type": "connector_tool",
    "connector_id": "mcpsrv_01WxYzAbCdEfGhIjKlMnOp",
    "tool_name": "search_tickets"
  },
  "action": "use"
}
```

Here the role grants `use` on the `search_tickets` tool of the connector named by `connector_id`.